An invite-cleanup tool at a stock-photo agency runs in two ways against the agency's Claude Console organization. Scheduled runs use a stored Admin API key, while an admin testing from a terminal uses a short-lived access token with the `org:admin` scope. The developer wants one HTTP helper for both.

The `Authorization` header accepts either credential in the same form:

```
Authorization: Bearer <credential>
```

The helper can drop in whichever value it was given, with no check for the credential type. An Admin API key has a second option, the `x-api-key` header:

```
x-api-key: <credential>
```

That alternative is for keys, so a helper that may receive a token should use the Bearer form. The same header rules hold for Enterprise Admin API keys, where a key missing a scope that the endpoint needs gets `403 Forbidden`.